**Q: What's the difference between `userSmsSession` and `GetSmsSessions` in the Zoom Phone API?**

Both are operation IDs for user-level SMS session endpoints, and both use `GET`. According to the Zoom Phone API reference in the partner-built Zoom plugin (anthropics/knowledge-work-plugins), `userSmsSession` gets a user's SMS sessions, while `GetSmsSessions` lists a user's SMS sessions in descending order. Their paths differ by a final `/sync` segment:

```
GET /phone/users/{userId}/sms/sessions        userSmsSession
GET /phone/users/{userId}/sms/sessions/sync   GetSmsSessions
```

Each takes a `{userId}` in the path. Despite its general-sounding name, `GetSmsSessions` is scoped to one user; the account's sessions come from a different operation, `GET /phone/sms/sessions` (`accountSmsSession`).